Thousands of words of brewing guidelines precede every question that homebrewers type into a beer recipe advisor. The text never changes, so the C# developer wants Claude Platform to reuse it between calls. Her first attempt wraps the instructions in an array literal, and the assignment to `System` fails to compile.

Prompt caching is the feature that fits, and in the Claude C# SDK it is requested by setting `CacheControl` on the text block that holds the long system prompt:

```csharp
System = new List<TextBlockParam> {
    new() {
        Text = longSystemPrompt,
        CacheControl = new CacheControlEphemeral(),
    },
},
```

The compile error came from the collection type. The implicit conversion to `MessageCreateParamsSystem` needs the concrete `List<TextBlockParam>`, and array literals don't convert. `CacheControlEphemeral` sets its `Type` to `"ephemeral"` by itself, so the empty constructor is enough.